**Q: I read that Claude Code permission-checks `< file` in Bash commands the same way as passing the file as an argument. Is that right?**

It was right for one release. Claude Code 2.1.232 (August 13, 2026) made Bash input redirections, written `< file`, permission-checked like their argument spellings on all platforms. The next day, Claude Code 2.1.233 (August 14, 2026) reverted that change, along with the 2.1.232 Bash permission change for Cygwin-style symlinks on Windows. The 2.1.233 release note said that a narrower version would return in a later release.

What you read describes 2.1.232, so don't assume it for other versions. `claude --version` shows which one you are running.